A clinic director oversees one team that represents asylum seekers and another that defends tenants. She wants to know which of their everyday documents an AI drafting tool has templates for.

The draft skill of the legal-clinic plugin, in Anthropic's claude-for-legal repository, lists a common template set by practice area.

For immigration it covers six documents: the I-589 asylum application narrative, client declaration, motion to change venue, motion to continue, FOIA request and country conditions summary.

For housing it covers four: the eviction answer, demand letter (repairs/deposit), motion to stay execution and discovery requests.

This is the common set. The skill tells Claude to match each request against the clinic's own template set, which it reads from `~/.claude/plugins/config/claude-for-legal/legal-clinic/CLAUDE.md`, so that file is where the director can confirm what her clinic has.